A bookkeeper receives supplier invoices as files attached to emails and asks a developer friend to pull those files out automatically from her Zoom mailbox.

The Zoom Mail API has one operation under its Messages.Attachments tag. It is listed in `references/mail.md`, the Mail reference in the `rest-api` skill of the partner-built Zoom plugin for Claude (repository `anthropics/knowledge-work-plugins`):

```
GET /emails/mailboxes/{email}/messages/{messageId}/attachments/{attachmentId}
```

The operation ID is `get_email_attachment`, summarized as "Get the specified attachment for an email." The path is nested under a message and has three placeholders to fill: `{email}`, `{messageId}` and `{attachmentId}`. The base URL is `https://api.zoom.us/v2`. The developer checks the exact scopes on the Zoom API Hub operation page before implementing, as the reference advises.